**`git add --renormalize .` when removing plugin files from Git LFS**

`git add --renormalize .` is the step that puts real files back into a marketplace repository after Git Large File Storage (LFS) left placeholders in a Claude Desktop on 3P plugin. The repository's owner deletes the `filter=lfs` lines from `.gitattributes`, runs the command in a clone that has the full files, and commits:

```bash
git add --renormalize .
```

Skipping the command leaves the placeholders in the repository. Once the owner has pushed that commit, update any pinned commit, including the plugin's `sha` in `marketplace.json`.